**What a verdict server needs in hand before the connection test**

Even the trial request sent during setup arrives signed, like all other requests from Claude Enterprise Inference hooks, so the AI security server that answers allow or deny needs its verification value early. You get one chance to see that value: it appears when the endpoint is first saved, and it should be copied before you click **Next**. Miss it, and it can be rotated but never displayed again. The value is the webhook signing secret.